A marketing director wants a video editor in the office on weekdays, following the team's editing process and reviewing a junior staffer's cuts, and company counsel has to work out how much of that oversight matters before the engagement begins. The worker-classification skill in Anthropic's employment-legal plugin addresses this in the control part of its intake.

Claude asks four things there. The first is who sets the worker's hours and schedule, the worker or the company. The second is where the person will work: the company's office, their own location, or either. The third is whether the company will direct how the work is done, meaning methods, process and sequence, or only what the end result should be. The fourth is whether the worker will supervise any of the company's employees. Each item in the director's plan answers one of these questions.